**Q: I learn better from concrete cases. What does the Design stage of Anthropic's AI-native SDLC playbook look like for something like a user interface?**

A: Front-end work is the case that the playbook itself calls the clearest example. It begins once the intent.md, the markdown proto-spec describing what is wanted, has been accepted. The product owner uses that file to mock up the design in Claude Design, which the August 21, 2026 playbook labels as beta. After iterating on the mock, the product owner exports it to Claude Code to build.